**What are the size limits on custom headers for a Claude API telemetry destination?**

The `headers` map on `POST /v1/organizations/telemetry_destinations` holds the request headers that the Claude API sends with every delivery to your OpenTelemetry collector. These limits apply:

- A destination can have at most 20 headers.
- Each name is at most 128 characters.
- Two names can't differ only in case, so `authorization` and `Authorization` can't both appear.
- Each value is printable ASCII of at most 4,096 characters.
- A value can't begin or end with a space.
- Names and values together are at most 16,384 bytes.

The total applies on top of the per-header limits, so several long values can exceed 16,384 bytes even when each stays under 4,096 characters.